# Worked example: a guest under Full access in two Claude Tag channels

An admin on Slack Enterprise Grid has set **How should Claude work in channels with guests** to **Full access**. A contractor is a Slack guest in two channels, neither of them shared with another company through Slack Connect. The admin wants Claude to use a federated gateway connection in both. The connection sits in a bundle together with one repository.

**#build-help** is not shared across workspaces. With a guest under **Full access**, the admin has three valid places for the bundle: the channel, the channel's workspace, or the **Slack** page. A channel rule would not be enough. The admin attaches it to the channel.

**#platform-help** appears in only one workspace, but it was created at the Enterprise Grid organization level, so it counts as shared across workspaces. For a shared channel with a guest under **Full access**, the bundle goes on the **Slack** page, and the connection is described in that page's custom instructions. The admin notes the side effect: a bundle on the **Slack** page applies in other channels too. Had the setting been **Channel only**, Claude couldn't use federated connections in #platform-help at all, with or without the guest, and attaching the bundle directly would not change that.

Before attaching anything, the admin reviews the contents. The contractor can have Claude use the bundle's other connectors and repositories, and the repository isn't meant for the contractor, so the admin uses a bundle that holds only the gateway connection. The contractor can also have Claude repeat the instructions it follows in the channel, so the admin removes an internal note and keeps only what the contractor may know.